**Where to enter a client ID for a Claude Desktop MCP server**

An administrator who has registered an OAuth client at an identity provider such as Google or Box needs a place to enter its ID. In the Enterprise Admin Console (claude.ai, then **Organization settings**), open **Connectors** under **Desktop 3P** and find the remote entry under **Managed MCP servers**. If no field for the client ID, secret, scope or tenant is visible, the **OAuth** menu is on a different setting. Switch it to **Bring your own client**, and paste the value from the registration into **Client ID**.